**Q: I'm building my first agent on the Claude API and I'm nervous about the bill. Should I design for low cost from day one?**

Get it working first. The Claude Cookbook guide "Cost Optimization on the Claude API" (published August 9, 2026) puts one step ahead of every cost lever: confirm that the agent actually solves your problem, whether or not its unit economics would scale yet. The reasoning is that if you can't build an agent that does the job at all, you certainly can't build a cost-optimal one. Once the agent works, an eval tells you how well it performs, and a baseline measurement gives you a number to improve. Levers such as prompt caching and model selection come after that.